**A few of us are working on one MCP authorization topic. Can the auth group spin up a sub-group and channel for us, like the old `#auth-wg-*` ones?**

Not anymore. The Model Context Protocol (MCP) Authorization Interest Group doesn't charter a sub-group, channel or meeting series for individual topics. Your topic gets a thread in the `#auth-ig` Discord channel instead.

If you already meet on your own, you are welcome to continue. Bring your outcomes back to the Auth IG Call by requesting agenda slots.

One exception exists. When a deliverable genuinely needs its own decision rights, a separate Working Group can still be proposed through the standard process. That route is meant to be the exception, and the default path is threads plus call slots.